`trackingId` is the join option that sets a tracking ID, an identifier for a user across sessions, in Component View of the Zoom Meeting SDK for Web. The Meeting SDK Web reference of the partner-built Zoom plugin (Anthropic's knowledge-work-plugins repository) passes it as a string in the options object of `await client.join({...})`, next to `sdkKey`, `signature`, `meetingNumber` and `userName`:

```javascript
await client.join({
  sdkKey: SDK_KEY,
  signature: signature,
  meetingNumber: meetingNumber,
  userName: 'User Name',
  trackingId: 'your-tracking-id-here'
});
```